The interactive path and the workload path are the two ways to get an `org:admin` token for the Workload Identity Federation (WIF) endpoints of the Claude Admin API. On the interactive path you sign in from your terminal with the latest version of the `ant` CLI, and the token acts as you, a user. The workload path serves CI and automation, where a federated token acts as a service account. Their permissions differ: the federated token cannot perform every WIF management operation.